**Effort level: the default drops from `high` to `medium` in Claude Sonnet 5.6**

Effort, on the Claude API, is a setting with named levels such as `medium` and `high` that affects how much the model thinks. Requests that leave it unset run at `high` on Claude Sonnet 5.5 and at `medium` on Claude Sonnet 5.6. Staying at `high` after the upgrade takes an explicit setting in the request. The level names don't map to a fixed amount of thinking across models, so `high` on Claude Sonnet 5.6 shouldn't be assumed to equal `high` on Claude Sonnet 5.5. Run your own tasks at several levels and compare.